A moving company's agent builds a plan for each customer: it checks truck availability, looks up routes, books a crew and writes a confirmation. Its developer reports the duration of the final Claude API response as the agent's speed, and dispatchers say that number doesn't match their day. For an agent, the wait that matters is the whole task. It includes every call in the agent loop and everything that happens between calls, such as running tools, the network and the application's own processing.

The developer starts the clock when a dispatcher submits a move and stops it when the plan is complete. That total breaks down approximately as calls × time to first token + output tokens ÷ output speed + everything else. The last response is one slice of it, and making that slice faster leaves the earlier calls and the gaps untouched.